**If I hit my usage limit halfway through a dynamic workflow in Claude Code, do I lose the agents that were running?**

Not from Claude Code 2.1.271 onward. In that release, dynamic workflows were improved to pause when you hit your usage limit and to continue automatically once the limit resets. Earlier, the affected agents were dropped. The same release made two changes to workflow sizing. The default dynamic workflow size became small on Pro plans, and the guideline for the medium size was lowered from 15 agents to 10.